**Q: Clearance program assignments for workspaces: which compliance events, which fields?**

Two activity types in the Claude Compliance API feed (`GET /v1/compliance/activities`) cover them. `platform_clearance_workspace_program_request_set` is written when a workspace's clearance program assignment is created or updated. `platform_clearance_workspace_program_request_cleared` is written when the assignment is removed.

Both activities include `program_slug`, the clearance program's identifier, and `workspace_id`, the workspace involved. Only the "set" activity adds `opt_decision`, which states whether the workspace is opted in or out of the program. Clearance grant requests use a separate pair of types, with `grant_request` in their names, and those carry `grant_type` where the program activities carry `program_slug`.